**Annotated trace: one run of a release-notes agent on the Claude API**

The user asks which of the company's services depend on a library whose new version has just shipped. The agent has web search / fetch, code execution and a client-side tool, `list_dependencies`, that the developer wrote.

1. **Claude fetches the announcement.** The release is newer than Claude's training cutoff, which is the case that the server-side web search / fetch tools serve, along with reading a specific URL. Claude issues the URL, Anthropic executes the fetch, and the content returns with citations.

2. **Claude writes a script.** The services are many, so the run uses programmatic tool calling (PTC). Claude's code invokes `list_dependencies` as a function inside a loop, filters for the library, and branches on whether the version is outdated. This is ordinary control flow.

3. **The script starts in the code execution container.** Code execution is the server-side tool for running code in a sandbox that the developer doesn't want to manage. Anthropic hosts the container, which has file and bash sub-tools built in.

4. **The container pauses.** The script has reached a tool call. Because `list_dependencies` is client-side, the developer's code executes it. A call to a server-side tool would pause the container too, since PTC scripts can call both kinds.

5. **The result goes to the code.** The dependency list is handed to the running script and stays out of Claude's context. Steps 4 and 5 repeat for each service.

6. **The script ends.** Its final output, the names of the affected services, is the only part of the script's work that returns to Claude, which then answers the user.